**Q: Long replies bug me. I figure customer-inquiry-intake can just save everything to a file and give me the filename?**

Not in place of the reply. The customer-inquiry-intake skill in the Claude for Manufacturing plugin tells Claude to print every document it produces in the reply, in full. Saving a copy as Word or Excel is fine, never as `.txt`, but a file instead of the reply is not, because a document only on disk has been neither seen nor checked. Three related rules apply. A record handed to another skill is saved and summarised, never pasted as raw YAML. Memory blocks are written where the plant's memory lives. The name on an approval is asked for, never taken from the account.